**Is there any automated way to confirm I haven't missed a spot while moving Python code from `anthropic` 0.x to 1.x?**

Use a static type checker. After 1.x of the Anthropic Python SDK is installed in the environment, `pyright` or `mypy` flags nearly all of the edits the upgrade requires. Compare that output with the list of call sites you built by searching the code, and investigate anything that appears on only one of them.

Two cautions apply. The order matters: install 1.x first, because the checker's coverage depends on having the new release in place. And "nearly all" is not "all", so treat the output as a cross-check on your inventory, not a replacement. Mocking and tracing tools that patch `httpx`, for instance, stop seeing SDK traffic silently.